**Improving a summary-based retrieval system**

Repeated queries perform better when the document summaries and initial rankings are cached. More precise results can come from reranking more than once, which matters most as the document set grows larger. The right trade-off between short and informative summaries is found by experimenting with length. These three recommendations, labeled caching, iterative reranking and optimal summary length, make up the best practices for summarization RAG (retrieval-augmented generation) in the Claude Cookbook guide "Summarization with Claude".